# Code review: a booking agent on Claude Sonnet 5.5 with thinking turned off

The change under review builds these Claude API request fields for Claude Sonnet 5.5:

```json
{
  "thinking": {"type": "between_tools"},
  "output_config": {"effort": "xhigh"},
  "tool_choice": {"type": "any"}
}
```

**Effort.** `between_tools` is the right way to turn thinking off here, as this model answers `disabled` with a 400 and no other model accepts `between_tools`. It works only at effort `high` or below, though, so `xhigh` (like `max`) gives a 400. The mode also allows no other `thinking` field and no per-message effort change. Lower the effort, or leave thinking on at a lower effort.

**Tool choice.** `any` and `tool` are rejected by Claude Sonnet 5.5, as they are by Claude Sonnet 5.6, Claude Opus 5.5/5.6, Claude Fable 5.1/5.2 and Claude Mythos 5.1/5.2. Use `{"type": "auto"}`, name the booking tool in the prompt, and add `strict: true` for schema-valid arguments. Structured outputs would also serve.

**Recovery path.** The description proposes `prefix_mismatch_behavior: "drop_block"` for the 400 `Invalid signature in thinking block`, which follows edited history under preserved thinking. That setting needs thinking on, so it is unavailable with `between_tools`. Strip instead: drop the named thinking block and all later ones, keep text and tool calls, and retry once. Should the transcript include `role: "system"` messages or two same-role messages in a row, drop every thinking block.

**Planned follow-up.** A thinking-on variant is meant to send `thinking.block_binding`. It needs the beta header `thinking-binding-controls-2026-08-01`, or the API replies `block_binding: Extra inputs are not permitted`. Where the controls beta isn't offered, leave the field out and keep strip-and-retry.